Separate federation rules, one for each environment, give Google Cloud workloads independent revocation in Anthropic's Workload Identity Federation (WIF). A federation rule matches a workload's Google-signed identity token and targets an Anthropic service account, allowing the token to be exchanged for a short-lived Claude API access token. With production and staging each on a rule of their own, revoking one of those rules leaves the other environments unaffected.